Being self-improving is the moat for any company right now, one interviewee argued in an August 20, 2026 guide, and the race goes to whoever reaches distribution fastest, since helping each customer is what allows self-improvement. He applied this to his own company's product, which learns with use who a customer's best customers are, what should be said, and what has worked or failed. The speaker was Kareem of Clay, who called Clay a "self-learning revenue engine" in "The Claude Code guide for startups."